A vintage-furniture dealer runs an agent on Claude Opus 5.5 that browses second-hand listings on a desktop and notes good finds. In one screenshot, the developer spots a listing photo with overlaid text addressed to AI agents, telling them to message the seller at once.

That is prompt injection: instructions planted in content that the model reads. Jailbreaks and prompt injection can affect Claude's computer use tool as they can any frontier AI system, including through instructions embedded in webpages or images. The security precautions for computer use therefore have to be applied to this agent.

Claude's computer use actions and logs should always be carefully reviewed and verified, so she records each action:

```python
import logging


def log_action(action_type, params, result):
    logging.info(f"Action: {action_type}, Params: {params}, Result: {result}")
```

Tasks requiring perfect precision or sensitive user information must not be left to Claude without human oversight.